For years, a parking app's backend has stamped `is_error: false` on each successful tool reply and sent an empty string on crashes. Now the team is adopting async tools on the Claude Messages API for a slow permit check with `claude-opus-5-6`, and adds a `status` field to the same replies.

Both habits need changing. A `tool_result` block can't hold `status` and `is_error` together, whatever the values are, and `is_error: false` counts. Drop `is_error` from any block that sets `status` to `running`, `completed` or `failed`.

A result with `status: "failed"` follows the same content rule as `is_error: true`: the `content` must be text, and it can't be empty.

```json
{ "type": "tool_result", "tool_use_id": "toolu_01", "status": "failed", "content": "The permit service timed out." }
```

A block with neither field means the same as `completed`.